**Silencing Claude in Slack without deleting the channel's setup**

A developer asked to make Claude stop replying in one Slack channel might reach for the delete call first. That can backfire, because deleting the channel from Claude Tag also drops its own on/off choice. The inherited value then applies, for example the one from the Slack workspace, and an inherited "on" brings Claude back at the next mention. The right tool in the Claude Tag API (beta, for Claude Enterprise organizations only) is a change to the channel's settings that turns Claude off.